`scan_pending` is an `error_code` that the Update Plugin endpoint (`POST /v1/organizations/plugins/{plugin_id}`) returns with HTTP 409. It applies when the organization has content scanning enabled and the requested Plugin version has a `content_scan.status` of `processing`, which means that its scan is still running. The fix is to retry the request once the scan finishes. Update Plugin changes and pins the version of an organization-owned Plugin served to members, and it is part of the Plugins API for Claude Enterprise organizations.